Explaining why fast mode is blocked doesn't require a TypeScript Agent SDK app to work out availability by itself, provided the session runs Claude Code v2.1.219 or later. Such versions always put the state (`"on"`, `"off"` or `"cooldown"`) in the initialize response and add a reason code beside it whenever something blocks fast mode. Versions before v2.1.219 dropped the state when fast mode was unavailable and never included a reason. In `SDKControlInitializeResponse`, the state is `fast_mode_state` and the reason code is `fast_mode_disabled_reason`.

```typescript
function fastModeStatus(init: SDKControlInitializeResponse) {
  return { state: init.fast_mode_state, reason: init.fast_mode_disabled_reason };
}
```